Leon has just received a compliance API key for the Claude API and wants a quick terminal test before he writes any application code. He has one project document ID on hand and is unsure where the key goes in the request.

The Get project document metadata compliance endpoint suits a first test, because it is a single GET that returns a document's metadata without its text. Leon puts the document's tagged ID, which looks like `claude_proj_doc_abc123`, in `DOCUMENT_ID` and his key in `ANTHROPIC_COMPLIANCE_API_KEY`, then runs:

```bash
curl https://api.anthropic.com/v1/compliance/apps/projects/documents/$DOCUMENT_ID/metadata \
    -H 'anthropic-version: 2026-10-21' \
    -H "Authorization: Bearer $ANTHROPIC_COMPLIANCE_API_KEY"
```

The key travels as a Bearer token in the `Authorization` header, and `anthropic-version` is set to `2026-10-21`. A 200 response is a JSON object with fields such as `id`, `filename`, `md5` and `size_bytes`.